**Say I pass four channel names to the Slack plugin's channel-digest command and I misspell one. I assume the other three still get summarized?**

Yes, that is how the command is written. In the partner-built Slack plugin in anthropics/knowledge-work-plugins, channel-digest has Claude look up each name with the `slack_search_channels` tool to get its channel ID. If a channel name can't be found, the command tells Claude to let the user know and to continue with the remaining channels. In your example, if the misspelled name matches no channel, Claude is instructed to report that it couldn't find that one and then go on to read and summarize the other three for the digest.